The Kubernetes database swap in a self-hosted Claude Managed Agents restore puts the restored database under the current database's name. It has four steps, in this order:

1. Stop the dispatcher, which manages sandboxes, and end the sandbox pods.
2. Stop the servers.
3. Rename both databases.
4. Run `ANALYZE;` on the restored database.

The two stop steps come first for a reason: if anything is still running at the swap, sessions created since the backup can lose their files before you copy them.